A farm co-op holds video meetings, but one board member only has a landline. The developer wants to describe that person for a phone invitation, and while laying out the window he also needs a type for a view's dimensions.

Both structs appear in the Zoom plugin's Windows API reference for the Zoom Video SDK:

```cpp
struct InvitePhoneUserInfo {
    const zchar_t* countryCode;
    const zchar_t* phoneNumber;
    const zchar_t* displayName;
};

struct ZoomVideoSDKViewSize {
    int width;
    int height;
};
```

`InvitePhoneUserInfo` keeps the country code apart from the number: `countryCode` and `phoneNumber` are separate fields, and `displayName` holds the name. All three are `const zchar_t*` strings, so the number is passed as text rather than as an integer. `ZoomVideoSDKViewSize` is simpler, with an `int` for `width` and another for `height`.